A beekeeping co-op's hive-log app keeps its tool settings in one shared config file, and the maintainer wants that file to cover every optional switch a tool can carry. The Claude API has six such tool definition properties, set on entries of the request's `tools` array:

- `cache_control` places a prompt-cache breakpoint.
- `strict` holds tool names and inputs to your definitions.
- `defer_loading` loads the tool on demand through tool search.
- `allowed_callers` limits who can call the tool.
- `input_examples` supplies sample inputs.
- `eager_input_streaming` chooses fine-grained or buffered input streaming.

Together they control loading, callers and input validation. The config file should record them per tool, because support depends on tool type. For instance, `eager_input_streaming` is for user-defined tools only, `input_examples` is unavailable on server tools (those Anthropic runs), and the wait tool accepts nothing but `cache_control`.